**Q: Checking my notes: the takeaway from the Illumina example in the Bio-Research plugin is that if I'm stuck, I should commit to a single constraint. Did I get that right?**

You did. The Parameter Fixation Strategy, part of the scientific-problem-selection skill in Anthropic's Bio-Research plugin, describes how Illumina's short-read sequencing first seemed inferior to long reads and yet prompted assembly algorithms and applications such as RNA-seq. The lesson it draws is that constraints don't limit creativity but focus it. Its advice for a scientist who feels stuck is to "fix ONE parameter and watch resourcefulness emerge." A parameter is one of the choices defining a project, for example the system, question, method or application.